The Enterprise AI Transformation Guide from Anthropic divides enterprise AI transformation into three steps that follow a set order. "Lay the foundation" comes first, "Launch a pilot" is second, and "Scale impact" is the third and last. The foreword marks the sequence in its own wording: organizations "begin" with the foundation, "next" launch pilots, and "finally" scale the successful ones.